Noor has just finished linking Vercel to Claude, minutes before a product launch. She wants a quick sign that the setup took effect, so that she doesn't tell the launch team to rely on something that isn't ready.

Claude Tag offers a simple check for the Vercel connector. Noor goes to a channel where the connector is on, starts a new thread, and sends:

```text
@Claude what can you access from this channel?
```

Vercel appears in Claude's list once the connector is live. Both conditions of the test count. The channel must be one where the connector is on, and the thread should be new, because new threads pick up a connector on their own while an existing thread needs someone to ask Claude to use the service by name. Seeing Vercel listed tells Noor the connection is working there.